`BetaClaudeTagBundle` is the object that the beta Claude Tag Get Bundle endpoint of the Claude API returns. It represents a Bundle, a named set of access that Claude can use in a Slack channel or workspace. An example 200 response shows seven fields, with `type` set to `"bundle"`:

```json
{
  "id": "id",
  "created_at": "2019-12-27T18:11:19.117Z",
  "description": "description",
  "display_name": "display_name",
  "instructions": "instructions",
  "type": "bundle",
  "updated_at": "2019-12-27T18:11:19.117Z"
}
```